**I run both the MCP server and the authorization server myself, on two hosts. Could I put them under one domain for Claude's OAuth discovery?**

Yes, that is an available alternative when you control both hosts. Serve the MCP endpoint and the authorization server behind a single custom domain, provided that the domain can route both `/.well-known/*` and your MCP path.

Merging them is optional. Claude finds the authorization server by reading your protected resource metadata (RFC 9728), and the server named there may sit on a different host from the remote MCP server. With either layout, unauthenticated requests must be answered with a `401`, and the `resource` field must equal the MCP server URL exactly as the user enters it in Claude.